**Q: Claude Tag's Monday post in my DM flagged something due Wednesday. Will it reserve working time for that automatically?**

It won't do so unprompted, but it will if you ask. With your calendar connector on your Claude account, Claude Tag blocks time by creating a calendar event when you request it in the direct message (DM), and only then.

Say Monday's post, from a routine that lists deadlines and threads at risk, included a security summary due on Wednesday. Reply under that post asking Claude to block time for the summary, and it creates the event. Listing a deadline never triggers a calendar change by itself. The @-mention is optional for that reply because it is in a DM.